# Code Review: Parsing a Claude API Federation Rule Response

A teammate submitted this Python helper. It summarizes the JSON returned by the Claude API's Update Federation Rule endpoint, `POST /v1/organizations/federation_rules/{federation_rule_id}`. A federation rule matches an external OIDC identity and mints an OAuth access token for a service account.

```python
def summarize(rule):
    assert rule["type"] == "service_account"
    return rule["id"], rule["service_account_id"], rule["subject_prefix"]
```

**The assertion reads the wrong level.** The example response has two `type` fields. At the top level the value is `"federation_rule"`; the value `"service_account"` belongs to the nested `target` object.

**The service account ID is nested.** It sits inside `target`, which looks like this in the example:

```json
{
  "service_account_id": "svac_01SDCCSbTxrXDpWc1phhtcfK",
  "type": "service_account",
  "service_account_name": "service_account_name"
}
```

The prefixes help when reading logs. The example's service account ID starts with `svac_`, whereas the rule's own `id`, `fdrl_01SDCCSbTxrXDpWc1phhtcfK`, starts with `fdrl_`.

**The subject prefix is nested too, and it is not the whole story.** The example's `match` object holds four fields: the strings `audience`, `condition` and `subject_prefix`, and `claims`, a map of names to strings. All populated matcher fields must pass, so a summary that shows only `subject_prefix` can misrepresent the rule.

The revised helper returns the entire `match`:

```python
def summarize(rule):
    assert rule["type"] == "federation_rule"
    return rule["id"], rule["target"]["service_account_id"], rule["match"]
```

Anyone extending this script to send updates should remember that `match` and `target` are replaced as whole objects when set, and that a referenced service account must exist in the organization or the request fails with 400.